Five seconds is the time that an LLM gateway in the `anthropic` format (`gateway_api_format: anthropic`) has to return its model list to Claude for Outlook. The response must be successful, and the check is made with a user's token. An IT team investigating a missing menu should confirm that `GET /v1/models` meets this limit, since that answer is what Outlook's model menu needs.